Users of GPL software receive a non-exclusive, worldwide, royalty-free patent license from every contributor, meaning a copyright holder who authorizes use of the Program, or a work it is based on, under the License. It covers making, using, selling, offering for sale, importing, running, modifying and propagating the work that contributor licensed, its "contributor version." The grant reaches the contributor's "essential patent claims," which leave out claims infringed only through further modification of that version. The grant sits in section 11 ("Patents") of the GNU General Public License v3.0, printed for FFmpeg 7.0.2 in THIRD_PARTY_NOTICES.md of anthropics/skills.